The `/init` command in Claude Code generates a `CLAUDE.md` file from the repository. It is run by entering:

```
/init
```

Once the file has been created, the assistant stops re-asking about the project's conventions. Engineers who promote Claude Code on their teams can share this as a technique, since a colleague can run the same command the next day.